# The Altitude Dance in Anthropic's Bio-Research Plugin

Anthropic's bio-research plugin, published in the GitHub repository anthropics/knowledge-work-plugins, includes a skill called scientific-problem-selection. Its fifth part, Skill 5, is titled "Decision Tree Navigation" and carries the nickname "The Altitude Dance". It starts from the observation that research projects rarely unfold in a straight line and need frequent course correction. The lesson it teaches is how to move fluidly between execution and strategic evaluation.

Those two modes are called levels. Level 1 is getting things done, with full immersion in experimental details or coding. Level 2 is critical thinking: the researcher steps back, clears their head and evaluates the work as if someone else had done it. The core principle is stated as "Learn the altitude dance", which means moving back and forth between the two frequently. According to the skill, the two cannot be done simultaneously, so a researcher has to alternate between them deliberately.

Frequent re-evaluation matters because the landscape changes once a project is under way. Initial experiments teach lessons, new papers are published, technology advances and assumptions get tested. For these reasons the skill holds that at any decision point a researcher should rarely follow the plan from 2 years ago, since a better alternative will exist. It also argues that most trainees should spend more time on their project's decision tree.

Three common failure modes show what happens when the alternation breaks down. A researcher stuck in Level 1 troubleshoots endlessly and never reassesses the plan. One who works only at Level 2 is a brilliant strategist who never rolls up their sleeves. The third has no rhythm and switches between levels randomly instead of deliberately.